An agency editor wants a casual, selfie-style ad built on a real photo of a presenter. Her draft prompt opens with "Compose a vertical 9:16 frame...", and she wants to know if the output will still look like the original photo.

According to the QuickDesign skill (anthropics/claude-plugins-community), it will not. With nano-banana-2, a prompt that opens with a compose-style verb produces a fresh, AI-looking image instead of editing the avatar, meaning the presenter's photo, even when several reference images are attached.

The last item of the skill's pre-generation checklist has Claude check that the prompt is edit-style (`Edit @Image1: ...`) rather than compose-style (`Compose a frame...`), noting that "Compose triggers regen and loses avatar authenticity." Here `@Image1` is the label of the first attached reference image. The editor's prompt should open with an edit verb instead:

```
Edit @Image1: add ...
```